A contractor's assignment has ended, and Farah's cleanup script should take that person off the project's access team. She copied the pattern from her add step, put the team's ID first and the person's ID second, and the call does not work.

The Anthropic Python SDK method for removing a user from an RBAC (role-based access control) group has a different signature from `add`: `remove(user_id, *, rbac_group_id)`. The user ID is positional, and the `*` makes `rbac_group_id` keyword-only.

```python
# client: an Anthropic Python SDK client
removed = client.organization.rbac_groups.members.remove(
    user_id,
    rbac_group_id=rbac_group_id,
)
```

This sends DELETE /v1/organizations/rbac_groups/{rbac_group_id}/members/{user_id} and returns a `DeletedRBACGroupMember`. The URL names the group before the user, which may be why Farah's ordering felt natural, but the Python call leads with the user.